**Left `limit` off my Compliance API request for local sessions and got exactly 100 rows, most recent on top. Is that normal?**

Yes, that is the default behavior of `GET /v1/compliance/apps/sessions/local`, the Claude Enterprise endpoint that lists sessions run on users' machines. The `limit` parameter caps how many sessions a single response holds. It defaults to 100, and the highest value you can use is 500. Sessions are sorted by `created_at` in reverse chronological order, so the newest one comes first. When several sessions share the same `created_at`, the server breaks the tie in a fixed order. To read beyond the first response, pass its `next_page` token as the `page` parameter on the next request.